Jonas, a site reliability engineer at a game studio, is adapting a token-usage check to the studio's Google Cloud (Anthropic managed) setup. He has changed the address, but the authorization line still references an Anthropic API key, and he wonders what belongs there.

For the Get Messages Usage Report endpoint on Google Cloud (Anthropic managed), Anthropic's example authenticates with a Google access token rather than an Anthropic API key. The `gcloud` command prints the token inline, and it is sent as a bearer token. The version header stays the same as on the Claude API:

```bash
-H 'anthropic-version: 2026-10-21' \
-H "Authorization: Bearer $(gcloud auth application-default print-access-token)"
```

Jonas replaces `$ANTHROPIC_API_KEY` with that command substitution and leaves `anthropic-version: 2026-10-21` untouched. His check relies on the legacy Usage and Cost API; a new integration should use `GET /v1/organizations/analytics/usage` in the Usage and Cost Analytics API.